`name` and `required` are two fields of a tag object in the `usageTags` setting of Claude Desktop on 3P, which defines usage tags (beta, Claude Desktop 18.57950.1 or later). `name` is the tag's name and accepts up to 64 letters, digits, dots, hyphens, and underscores. `required` is optional; when it is `true`, users must fill in the tag to create a project.

```json
{"usageTags": [{"name": "client", "required": true}]}
```